**Most of my work in Drata is around evidence. What does the Claude plugin give me for that?**

Six of the tools in the Drata plugin for Claude deal with evidence. Four are named for evidence itself: `Drata_createEvidence`, `Drata_getEvidence`, `Drata_listEvidence` and `Drata_deleteEvidence`, which gives you create, get, list and delete. The remaining two are named for evidence artifacts: `Drata_listEvidenceArtifacts` and `Drata_deleteEvidenceArtifact`. Note that the list tool uses the plural "Artifacts" and the delete tool uses the singular "Artifact". Evidence is one of the areas whose full lifecycle Drata's MCP server covers inside the Drata platform, according to Drata's listing in the Claude marketplace.